**Decision Guide: RTMS or the Reports API for Zoom Meeting Data**

Two patterns in the Zoom plugin's guide "Retrieve Meeting Details and Subscribe to Events" differ mainly in when the data arrives. The plugin is a partner-built Claude plugin in anthropics/knowledge-work-plugins. Pattern 4 pairs the REST API with RTMS, a WebSocket channel for live media and events that a bot consumes. Pattern 5 pairs the REST API with Zoom's reports, which hold historical data rather than real events.

| Question | Pattern 4: REST API + RTMS | Pattern 5: REST API + Reports |
|---|---|---|
| When is data available? | In real time | Only after the meeting ends |
| Which skills are needed? | `zoom-rest-api` → `rtms` | `zoom-rest-api` only |

**Choose RTMS** when the product does AI transcription, translation or sentiment analysis, runs a meeting recording bot, processes audio or video streams in real time, or performs compliance monitoring.

**Choose Reports** for historical analysis, batch processing, audit logs, compliance reports and backup/recovery systems, or whenever there is no real-time requirement.

Compliance appears on both lists in different forms. The guide places compliance monitoring under the real-time RTMS pattern and compliance reports under the historical one.

One warning rules Reports out for live work. The guide states that the Reports API supplies only historical data once a meeting has finished, is not suitable for real-time monitoring, and has no WebSocket or webhook integration. Its intended uses are auditing, analytics and compliance.